# Meeting minutes: planning changes to EFS storage

**Topic:** Customer-owned storage for Enterprise Frontier Safeguards (EFS, in beta). Illustrative planning session for two organizations that one platform team administers.

**1. Organization A stops using its Amazon S3 bucket through the Admin API.**
Marta listed what each workspace needs. A workspace's `inference_data_privacy` object has two storage fields, `safeguards_storage` and `transcripts_storage`, and every one that names the bucket must be set to type `internal`. Two workspaces name the bucket in both fields, and one request can change both. Marta reminded the group that a detach doesn't take effect right away, the same as an attach.

**2. Policy blocks the detach.**
Organization A's policy currently requires customer-owned storage. The planned request sets `safeguards_storage` to `internal` and `human_review` to `enabled`. For a workspace that keeps Sealed Safety Data, Anthropic would refuse it with `workspace_policy_violation`. A policy that requires Anthropic Human Review to be off would cause the same refusal.
*Decision:* Change the policy, then send the requests.

**3. Policy also blocks the later delete.**
Kenji asked whether the External Storage, Anthropic's record of the bucket, could be deleted early. It can't: the bucket is `active`, and Anthropic refuses the delete in that status. The policy lists the bucket as well, which is a separate reason for refusal until the bucket is removed from the policy.
*Decision:* Remove the bucket from the policy before attempting the delete.

**4. Organization B wants a new Google Cloud Storage bucket.**
Anthropic limits the number of buckets, so this move begins with the Anthropic account team.
*Action:* Kenji contacts them before anyone starts the move.